A user's busy times and availability schedules can be looked up from Claude through three named tools. Busy times correspond to `availability-list_user_busy_times`. Schedules correspond to `availability-list_user_availability_schedules` for the list and `availability-get_user_availability_schedule` for one schedule. All three are user availability tools of Calendly, shown under Tools on its page in the Claude marketplace.